`"severity_id": 1` appears on all Security posture events that you map from the Anthropic Compliance API to Open Cybersecurity Schema Framework (OCSF) 1.6.0. The value means Informational, and it is set by your pipeline rather than read from an activity field. Because it never varies, it carries no ranking between events. An alert gets its priority from the detection rule that raises the alert.